**The cost buildup in Claude for Manufacturing's quote-build skill**

Claude for Manufacturing is an Anthropic plugin, published as a reference implementation, with skills for plant work such as quoting make-to-order jobs. Its quote-build skill includes a reference file on the cost buildup, which opens by declaring that "cost basis shown" is the whole point of the skill. Every line of a quote therefore carries two things: its source and its assumption.

The reasoning starts from the estimator's position. An estimator will not trust a number that has no derivation and cannot defend it to a customer. The file calls a quote that says only *$14,720* useless. It contrasts that with one reading *$14,720, of which $6,100 is material at the price we paid on PO-8841 in June, plus 8% scrap allowance*, which is usable, defensible, and can go to a manager without being re-derived.

Seven lines make up the buildup:

1. Material
2. Labor
3. Machine and burden
4. Setup
5. Outside processing
6. Tooling
7. Margin

The first and last lines illustrate the principle. Material is quantity × price, plus a scrap allowance. The allowance exists because a plant buys more stock than the finished part needs, since some of it is cut away or ruined.

Margin goes on top, following the configured rules, and always stands as its own line. The skill's instruction is "Never bury margin inside another line." An estimator negotiating with a customer has to know exactly how much room there is, and a margin folded into the material line cannot be seen by the estimator or by the estimator's manager.